Client and credit tasks each have a matching tool in one Claude marketplace plugin. Managing clients is covered by create_client and list_clients. Assigning a website is covered by assign_website, generating a magic login link by generate_magic_link, and allocating credits by allocate_credits. These five tools are part of the extension that Lindo AI, a website builder platform for agencies, lists on claude.com for use in Claude.